`sources.instructions`, in the Anthropic Terraform provider's `anthropic_beta_claude_tag_slack_workspace` data source, is typed as an Attributes List. That sets it apart from the other members of `sources`, which are each a single Attributes value. The list contains every settings level that contributes text to the `instructions` setting. Entries run broadest first, matching the order in which their text is joined. When no level contributes any text, the list is empty.

```text
sources.instructions    (Attributes List)
sources.model           (Attributes)
```